Priya, a marketing coordinator whose agency has a Team plan, schedules a Monday-morning task that gathers campaign numbers. Her habit is to leave her laptop open and plugged in all Sunday night so the job won't be missed, and she would like to pick the work up later from her phone on the train.

Cowork sessions in the cloud remove the need for that habit. Because they run on Anthropic's infrastructure instead of her laptop, scheduled tasks still run when the laptop is closed and none of her devices is online. The same work also carries on across desktop, web, and mobile, so she can begin at her desk and continue on her phone. A local session, by contrast, runs on her own computer.